# When a Claude Fable 5.2 thinking block stays usable

Claude Fable 5.2 always uses adaptive thinking, and its reasoning is carried between Messages API turns in `thinking` blocks. Three things determine whether a block sent back is still used: the content before it, the model receiving it, and the account sending it.

**Preceding content.** A block is valid only against the `system` prompt, `tools`, and messages that came before it. The API verifies this with a prefix check. When any of that content has changed, the request gets a 400 error, which a retry of the same body does not clear. The `prefix_mismatch_behavior` setting governs this response. Its default, `"error"`, fits production code in which a mismatch can only be a bug. The alternative, `"drop_block"`, needs the `thinking-binding-controls-2026-08-01` beta header and lets the request continue without the affected reasoning. Because dropping blocks can raise output tokens, `"drop_block"` is meant only for the period while the edit is being fixed.

**Receiving model.** Compatibility is directional. Claude Fable 5.2 reads blocks from Claude Fable 5, but neither Claude Fable 5 nor Claude Opus 5.5 reads blocks from Claude Fable 5.2. A move to another model produces no error for unreadable blocks. The API removes them, completes the request, and doesn't bill the removed input tokens. Sending the same beta header makes the removals visible: each appears in `input_transformations` with `reason: "model_binding_mismatch"`.

**Account.** The API also discards Claude Fable 5.2 blocks produced by another account. A stored conversation should be replayed through its originating account or one linked to it.